**OpenTelemetry environment variables and self-hosted Managed Agents telemetry**

The standard OpenTelemetry environment variables turn on traces and metrics in self-hosted Claude Managed Agents, the deployment in which you run the server, its database, and the sandboxes. Until you set them, the server records neither traces nor metrics. Once they are set, they also determine the destination: the server sends the data only where the variables point. Metrics have one more outlet, a Prometheus endpoint, which is not on by default.